# Design Note: Context Management for a Long-Running Agent on Claude Sonnet 5.6

**Constraint.** The agent calls Claude Sonnet 5.6 on the Claude API and sends thinking blocks back each turn. This model has preserved thinking, so every such request gets a prefix check. The check takes what stands before a block in the current request (`system`, `tools`, and earlier messages) and compares it with what the block's signature recorded at the time Claude produced it.

**Shrinking the context.** The comparison uses what the agent sent, not what Claude ended up reading. Compaction at a token threshold and context editing alter only what Claude reads, so neither ever counts as a change. The design relies on them. On-demand compaction isn't covered by this rule, because it has separate conditions for keeping thinking valid.

**What is compared after compaction.** Once a threshold compaction block exists, the compared messages start at that block. `system` and `tools` remain part of the comparison, so the agent keeps both fixed. With async tools, two further items are compared for each tool call still running at the compaction block: the call itself and its last result before the block.

**Fetched content.** Two inputs follow a different rule. For a file sent by URL, the API compares the content it fetched. On the Claude API, the same holds for an MCP tool list. An identical URL therefore doesn't guarantee a match, so the agent references files whose content stays fixed and pins each MCP server's tool list when it uses the MCP connector.

**Branching.** The previous request plays no part in the check, and neither do sessions, IDs, or users. The agent can fork a conversation or resend it in a new request, and identical content passes.